Enabling fine-grained tool streaming on the Claude API takes one setting on the request and one on the tool. The request must have streaming turned on, and every user-defined tool whose input should arrive unbuffered must include `eager_input_streaming` with the value `true`. The tool's input then reaches the client as Claude generates it. Server-side JSON validation is skipped for that input, so the client has to be ready for JSON that is partial or invalid.